**Q: So I signed in with Anthropic's `ant` CLI from my WSL terminal, then launched my script from regular Windows, and it acts like I never signed in. What did I miss?**

Run the script inside WSL too. When you sign in with the `ant` CLI inside Windows Subsystem for Linux (WSL), your code needs to run there as well so that it finds that sign-in.

Installing in WSL was a valid way to get the CLI on Windows, using the curl installer:

```bash
curl -fsSL https://platform.claude.com/install/ant.sh | sh
ant --version
```

In a Claude Managed Agents self-hosted sandbox setup (beta), your own machine uses the CLI or an SDK to create sessions and read queue stats.